For streamed requests, client-side fallback (beta) reuses the stream that the app already has open. When the Claude SDK middleware retries a refusal, it adds the fallback model's events to that stream, so existing streaming code carries on unchanged and the serving model can be read from the final message. The exception matters: certain refusals aren't retried during streaming, which means the app must still examine the stop reason.